**`default_model`**

The `default_model` setting in the Compliance API's effective organization settings response (GET `/v1/compliance/organizations/{organization_id}/settings`) reports the organization-wide default model, along with the effort level that new conversations start with. It does not apply everywhere. A custom role's own default replaces it for that role's members, and in unified Chat and Cowork, efficient mode or the model router replaces it. The setting is omitted when no single organization-wide default exists, or when the default is not a publicly available model.